**Our onboarding code creates a fresh user profile on every link. Fine for returning customers whose connection ended?**

Change that path for returning customers. In Linked billing, part of the Claude Platform OAuth beta, a customer whose connection has ended shows as **Unlinked** in the Claude Console, and their user profile (`uprof_…`) still exists in your organization. Send them to approve again with that existing profile. A new profile would split their usage history between the old record and the new one.

You can also skip any unlink step in this case. The connection, which tied their Claude organization to the profile, has already ended, so there's nothing left to unlink.